Keeping the prompt cache intact while moving Claude Sonnet 5.5 to a different effort level mid-conversation calls for a per-message effort change, a beta feature. Editing the request's top-level `effort` would invalidate the cache instead. One condition applies: the conversation must use adaptive thinking. If requests send the setting below, a per-message `output_config.effort` that differs from the level in effect fails with a 400 error.

```json
"thinking": {"type": "between_tools"}
```